**Customer-supplied values in a Managed Agents grant**

Most of the JWT that Anthropic sends your authorization server for a Claude Managed Agents agent is filled in by Anthropic, but the customer running the agent supplies three optional values. An agent name such as "Ticket triage", cut to 64 characters, goes in `nickname`. A scope from the customer's credential, such as `tickets:read`, goes in `scope`. An account identifier that you assigned, such as `acme-prod`, goes in `aud_tenant` when the credential has one. The JWT is a workload authorization grant, a beta feature enabled on request.